A patent number such as `D712,345` signals a design patent, and it takes a matter out of the utility patent track. When that D-number branch applies, Claude is instructed to stop and not continue into the steps written for utility patents. Those steps presume a patent whose number lacks the `D` (design), `RE` (reissue) and `PP` (plant) prefixes. The rule belongs to the patent mode of infringement-triage, a skill in Anthropic's ip-legal plugin within the claude-for-legal repository.